A small firm building a real-estate listing writer copied its domain verification value into an IT ticket, where it waited six weeks. When the entry finally went in, clicking **Check** reported that the record had expired.

The DNS record that proves a domain for a Linked billing app, a feature of the Claude Platform OAuth beta, is good for 30 days. The count begins when the Claude Console first displays the record, so the weeks spent in the ticket queue used up that window.

To recover, the developer clicks **Get a new record** and adds the new TXT record wherever the domain's DNS is managed. Then **Check** can be clicked again. Because a DNS change can need up to 48 hours to take effect, the new record should go in well before its own 30 days run out.